**Status line silently fails with a C:\ path**

*Claude Code on Windows. My `statusLine` command points at `C:\Users\username\script.mjs`. Nothing shows up and there's no error. Why?*

The backslashes are the likely cause. With Git Bash installed, Claude Code runs the status line command through it, and Git Bash reads unquoted backslashes as escape characters. Your path arrives at the script runner with its separators stripped out, and the command fails without any visible error.

Rewrite the path in the `command` string with forward slashes, as in `C:/Users/username/script.mjs`. The `~` shorthand works too and expands to your Windows home directory. For example, this setting runs a Bash script under Git Bash:

```json
{
  "statusLine": {
    "type": "command",
    "command": "~/.claude/statusline.sh"
  }
}
```